`bash` is the built-in tool of Claude Managed Agents (beta) that runs bash commands in a shell session. It is part of `agent_toolset_20260401` and is enabled by default when that toolset is included. Sessions with async tools add a condition worth knowing: there, the agent calls its tools from scripts, and several scripts can use the shell.